**Do I have to add the STS web identity permissions by hand for everyone who uses Claude Platform on AWS?**

That depends on the policy each principal has. Every caller needs `sts:GetWebIdentityToken` and `sts:TagGetWebIdentityToken`, because the Claude Platform on AWS gateway calls AWS STS as the caller. A principal already holds both actions if it has administrator access or one of these AWS managed policies:

- `AnthropicFullAccess`
- `AnthropicLimitedAccess`
- `AnthropicReadOnlyAccess`

A custom IAM policy has to grant the two actions itself. This can catch you when you test as an administrator, see requests succeed, and then deploy under a hand-written policy that lists only `aws-external-anthropic` actions. Those requests fail with a 403 `permission_error`.